The Trellis plugin for Claude, which serves trial court litigators, sorts most of its tools into two groups by name prefix. Tools in the Search group begin with `Search-`, and tools in the Analytics group begin with `Analytics-`. Each group has its own instructions tool, `Search-get_server_instructions` and `Analytics-get_server_instructions`. Three general tools carry no prefix: `get_server_instructions`, `list_skills` and `get_skill`.